A sticky note on a developer's monitor reads "tests, lint, THEN commit." He still forgets the lint step about once a week, and he types out the same instructions to Claude Code whenever he remembers.

A Claude Code skill can turn that routine into a single slash command, and he can create one simply by asking in plain language. Anthropic's Claude Code communications kit gives this example prompt:

```
make me a /ship skill that runs tests and lint before commit
```

The request supplies the command name, `/ship`, and describes what the skill should do. Before building one, it is worth typing `/plugin` to browse what's available, since skills get bundled and shared as plugins and someone may have built it already. More on skills is at code.claude.com/docs/en/skills.